**Core APIs and inputs on Claude Models on Google Cloud (Anthropic managed)**

Claude Models on Google Cloud (Anthropic managed), the Claude API that Anthropic runs and that you reach through your Google Cloud project, offers both the Messages API and the Models API. These features are available with them:

* Batch processing, the Files API and token counting
* Message streaming, including fine-grained tool streaming
* Citations and search results
* PDF support, vision (images) and multilingual support
* Fast mode and data residency

The **Availability** section on a feature's page shows which models support it.